Flagging and sizing against the IPS target need raw figures rather than a subagent's interpretation, so in Anthropic's Claude for Financial Advisors plugin the main agent keeps that work for Steps 3 and 4 of the alts-brief skill. What the brief says about a platform has two possible origins: the schema block from its read, or the main agent's own inline read. Searching for tools is neither. Estimates, "approximately", ranges, differing as-of dates, `NOTHING FOUND` lines and "— pending" cells all carry through. The subagent that fills the block without summarizing is `source-extract`.